If Claude Fable 5.2 (`claude-fable-5-2`) declines a request on policy grounds and nothing else is configured, the request ends there. The Claude API can instead hand the identical request to another model inside that one call, but only when asked. The opt-in is the beta server-side `fallbacks` parameter, recommended as a default for this model. Batches API requests cannot carry it; Amazon Bedrock, Vertex AI and Microsoft Foundry do not offer it, and Claude Platform on AWS is not listed as supported.